Setting up a screenplay feedback tool, a developer types `claude-opus-5-5` into the settings file and then hesitates. A colleague's comment beside the line asks, "Does this name always point to the same thing?" Neither of them knows how Claude's model names are organized, and they have been inferring rules from the strings they happen to have seen.

Claude Platform has a page for this, titled "Model IDs and versioning." It explains how three naming concepts work: model IDs, aliases and pinned snapshots. The address is https://platform.claude.com/docs/en/about-claude/models/model-ids-and-versions.

A model ID is the string that identifies a model on a platform, and it can differ between platforms. Claude Opus 5.5 is `claude-opus-5-5` on the Claude API and `anthropic.claude-opus-5-5` on Amazon Bedrock. For aliases and pinned snapshots, the two developers read the explanations on that page before resolving the comment.